Time spent transmitting a file frame counts against the budget your AI security server has for judging a file in Inference hooks for Claude Enterprise (file checks are in beta). The budget starts at its maximum, 10,000ms, and can go as low as 1ms; exceeding it is handled as though the server were unreachable. You adjust it in **File verdict timeout (ms)** under **Check files**, including before file checking is switched on. Confirm with Enter or **Save changes**, then allow about a minute for all Anthropic servers to pick it up.